**Letting a co-browsing agent see form validation errors**

So that a support agent sharing a customer's form through the Zoom Cobrowse SDK can spot a bad entry and advise on it, each field is given a CSS class when it loses focus: `invalid` if `e.target.validity.valid` is false, `valid` otherwise. One capture-mode listener on the form does this.

```javascript
form.addEventListener("blur", (e) => {
  if (e.target.validity.valid) {
    e.target.classList.add("valid");
  } else {
    e.target.classList.add("invalid");
    // Agent can see this and provide guidance
  }
}, true);
```

The Form Completion Assistant use case of the partner-built Zoom plugin, in Anthropic's knowledge-work-plugins GitHub repository, titles the technique Real-Time Validation Assistance.